**`max_items = 0` on `anthropic_beta_claude_tag_bundles` fetches everything, correct?**

Correct. In the Anthropic Terraform provider, which is in public beta, `max_items` is a Number that sets the maximum number of items this data source fetches. When it is 0, all items are fetched, and the same happens when you leave it unset. To cap the result, give it a limit:

```hcl
data "anthropic_beta_claude_tag_bundles" "some" {
  max_items = 10
}
```

That block fetches at most 10 Claude Tag Bundles into the read-only `items` list. `max_items` is one of the data source's two optional arguments. The other is `betas`, a List of String with extra values for the `anthropic-beta` header.